**Q: What happened to the `ralph-wiggum` plugin in Claude Code? Was it removed?**

It was renamed. The plugin that the deprecated `claude-code-plugins` marketplace offered as `ralph-wiggum` is now `ralph-loop`, and its commands start with `/ralph-loop:`. Check first whether those commands are already available in your Claude Code session. If they aren't, install the renamed plugin from Anthropic's official marketplace by running this in your shell:

```
claude plugin install ralph-loop@claude-plugins-official
```

It is one of just two `claude-code-plugins` plugins that may need action from you. The other is the retired `claude-opus-4-5-migration`.